A recruiting agency's internal tool drafts job descriptions with Claude Opus 5.6 and prints them word by word. The team lead now wants each draft followed by the number of tokens it used, but the printing loop only ever sees scraps of text.

The Claude API Python SDK keeps the whole reply while it streams. Once the loop over `stream.text_stream` has ended, call `stream.get_final_message()`, still inside the `with client.messages.stream(...) as stream:` block. It returns the complete message, and `final_message.usage.output_tokens` holds the output token count.

```python
with client.messages.stream(
    model="claude-opus-5-6",
    max_tokens=64000,
    messages=[{"role": "user", "content": "Draft a job ad for a pastry chef"}]
) as stream:
    for text in stream.text_stream:
        print(text, end="", flush=True)

    final_message = stream.get_final_message()
    print(f"\n\nTokens used: {final_message.usage.output_tokens}")
```

The indentation matters here: the call comes after the `for` loop and remains within the `with` block.